**How does `ant` decide between text and base64 for an `@` file, and can I override it?**

An `@` file reference in `ant`, the Claude Platform CLI, is a path such as `"@./scan.pdf"` whose contents get inlined into a request field. By default the CLI detects the file's type, and binary files are encoded as base64 automatically.

Two prefixes let you take control of the encoding:

- `@file://` forces plain text.
- `@data://` forces base64.

Plain `@` is enough when automatic detection gives the result you want, as with a PDF placed in the `data` field of a base64 document source. Switch to one of the explicit prefixes when you need a specific encoding.